**Q: I'm new to this. Are Claude batch jobs limited to plain text prompts? My requests include images and tool definitions, and they share a long cached system prompt.**

They aren't limited to plain text. The Message Batches API, which processes Messages API requests asynchronously at 50% of standard prices, supports most Messages API features, and that includes vision, tools and prompt caching. All three parts of your requests are covered. For caching, a block in a shared `system` list can carry `"cache_control": {"type": "ephemeral"}` inside batch requests.

"Most" does leave exceptions. A batched request can't set `stream`, `speed`, `fallbacks` or `max_tokens: 0`, and it can't use async tools, meaning the wait tool or `status` on a `tool_result`.